**Merging two hand-kept model lists**

In a bicycle-courier dispatch system, Claude enters pickup requests on clients' web portals. The code keeps two long hand-written arrays of allowed models, one for Amazon Bedrock (bedrock-runtime) and one for Claude Platform on AWS, and a developer wonders how much of that is duplication.

Nearly all of it is. The portal work uses the browser use tool through the Messages API, and for this tool the two platforms share eleven models: Claude Fable 5.2, 5.1, and 5; Claude Opus 5.6, 5.5, 5, and 4.8; Claude Sonnet 5.6, 5.5, and 5; and Claude Haiku 5.5. The only difference is Claude Mythos 5.2 and Claude Mythos 5.1, which Amazon Bedrock (bedrock-runtime) lists and Claude Platform on AWS does not. He keeps one shared array and appends the two Mythos models for the bedrock-runtime path alone.